Luca, the lone IT person at a small design agency, has this address from his identity provider: `https://idp.example.com/tenant/.well-known/openid-configuration`. He is setting up browser sign-in for the bootstrap server, which supplies per-user settings to Claude Desktop on 3P, and he wonders how much of the address to paste.

It belongs in the `issuer` attribute of `bootstrapOidc` (since version 1.10628.0), trimmed. The value is the identity provider's discovery URL without `/.well-known/openid-configuration`. The trailing slash needs a check: Luca opens the discovery document and reads its `issuer` value. If that value ends with a slash, his entry must end with one too. His does, so he writes:

```json
{ "clientId": "agency-desktop", "issuer": "https://idp.example.com/tenant/" }
```

The key is MDM only, so it goes in the local configuration file or, as one JSON string, in an MDM profile.